Linked accounts can read each other's thinking blocks, the encrypted reasoning that the Messages API returns. This matters on Claude Mythos 5.2, Claude Fable 5.2, Claude Sonnet 5.5, and Claude Haiku 5.5, where only the creating account or a linked account can read a block. Accounts are linked automatically when they belong to the same Claude Platform parent organization, the same AWS organization, or the same Google Cloud organization.